**Q: After I send the Wolfram output back to Claude, shouldn't the stop reason still say `tool_use`?**

In the April 3, 2024 Claude Cookbook recipe "Using the Wolfram Alpha LLM API as a tool with Claude", it changed. The recipe uses the Anthropic Python SDK and sets the model to `claude-haiku-5-5`. In the population example, the first response stopped with `tool_use`, meaning that Claude was requesting the `wolfram_alpha` tool. The application ran the query and returned the output in a `tool_result` block inside a user message:

```python
{
    "type": "tool_result",
    "tool_use_id": tool_use.id,
    "content": str(tool_result),
}
```

Here `tool_use` is the tool request block from the first response, and `tool_result` is the Wolfram text. The second response had stop reason `end_turn` and held a single text block containing the answer.